Volunteers at a community seed library read Spanish, so the developer of its Python lookup agent translates Claude's reasoning and writes the translation over the original in the conversation history. The next Claude API request, the one carrying a lookup result, fails with a 400 error.

The cause is the rule for thinking with tool use. Thinking blocks are the content blocks that hold Claude's reasoning, and a tool loop has to return them unchanged. If the loop edits them, or rebuilds them from their parts, the API answers with a 400 error. The translation belongs on the volunteers' screen only, and the history gets the original response:

```python
# Send the response back whole, thinking blocks included
messages.append({"role": "assistant", "content": response.content})
```

Anthropic's inventory agent tutorial does this on `claude-opus-5-6` with adaptive thinking, appending each response before it appends the tool results.